The `span.outcome_evaluation_end` event of Claude Managed Agents (beta) has two triggers: the grader finishes evaluating one iteration against the outcome's rubric, or the session is interrupted while an outcome is active. Either way it ends an evaluation cycle. Its shape:

```json
{
  "type": "span.outcome_evaluation_end",
  "id": "sevt_01jkl...",
  "outcome_evaluation_start_id": "sevt_01def...",
  "outcome_id": "outc_01a...",
  "result": "satisfied",
  "explanation": "All 12 criteria met: revenue projections use 5 years of historical data, WACC assumptions are stated, sensitivity table is included...",
  "iteration": 0,
  "usage": {
    "input_tokens": 2400,
    "output_tokens": 350,
    "cache_creation_input_tokens": 0,
    "cache_read_input_tokens": 1800
  },
  "processed_at": "2026-03-25T14:03:00Z"
}
```